**Decision guide: choosing a skill in the Juniper Square plugin for Claude**

The right skill in the Juniper Square plugin for Claude depends on the question being asked. Each entry follows the description in the plugin's Claude marketplace listing. GP means general partner and LP means limited partner.

**"Who owns what in this workspace?"** Choose entity-org-chart. It builds a boxes-and-lines chart of a Juniper Square workspace's investment entities, marks ownership on every link, and publishes the result as a Claude artifact. When a table is more useful, it can instead produce a roll-up of every position a fund owns.

**"What should I know before meeting this organization?"** Choose investor-tearsheet. A GP heading into an LP or prospect meeting gets a single source-attributed page, also published as a Claude artifact, drawn from Juniper Square data and the organization's public footprint.

**"Who has not finished paying this capital call?"** Choose capital-call-follow-up. It identifies all investors who still owe, partial payers among them, and checks both that the notice was published to them and whether they opened it.

**"Did every investor get their paperwork?"** Choose document-coverage-audit. For a given tax year or quarter, it checks each investor in a Juniper Square fund for receipt of a K-1, 1042-S, NAV (net asset value) statement or account statement, and it flags what a quick search misses.

**"How do these files become an offering data room?"** Choose data-room-builder. Working from the GP's own files, it builds or extends a Juniper Square data room: deal terms come from the PPM (private placement memorandum) or teaser, the folders are laid out, and every file is uploaded with NDA, watermark and download settings.